**When to use structured outputs for speed**

Structured outputs, a Claude API feature, enforces the shape of a response by means of a schema. As a latency lever it suits two situations: a free-text answer would arrive with a preamble, or the application would have to parse the text to get what it needs. Fewer output tokens mean a shorter time to finish, since the model writes them one by one. A new or changed schema incurs a one-time compile wait, so schemas should stay stable. The feature changes what the model writes, so the result is checked on an eval.